**`max_tokens` sized for the answer alone (Claude API, thinking on)**

`max_tokens` is the output ceiling of a Claude API request, and thinking counts against it along with the visible text. A value chosen by estimating only the length of the answer leaves no allowance for reasoning. Once Claude thinks about a hard request, such a value is often too small, and the response ends before the answer is complete. The response reports this as follows:

```json
{ "stop_reason": "max_tokens" }
```